`claude mcp add` is the CLI command that the Claude Code ROI guide (in the GitHub repository anthropics/claude-code-monitoring-guide) uses to register the Linear MCP server. The guide notes that Claude Code has built-in MCP support, so the server is added with one line that names it `linear` and runs `mcp-remote` through `npx` against Linear's MCP URL:

```bash
claude mcp add linear -s user -- npx -y mcp-remote https://mcp.linear.app/sse
```